A developer looking for a way to ask an MCP server "what am I subscribed to?" won't find one in MCP Events, since the Beta extension defines no method that enumerates subscriptions. The design places that record on the other side of the connection. Whatever state the server holds can be rebuilt by the client whenever needed, and this works because the client owns its list of subscriptions.